An amateur astronomy society wants an agent that runs scripts over telescope readings and plots how a star's brightness changes. The volunteer drafting the budget has listed three costs: tokens, time the agent is active, and hours for the container where the code runs.

On Claude Managed Agents, the third line should be deleted. Session runtime, charged at $0.08 USD per session-hour while the session's status is `running`, replaces the container-hour billing model of code execution. You are not billed for container hours on top of it.

A two-hour analysis spent entirely in `running` therefore has a time-based cost of 2 × $0.08 = $0.16 USD, plus the tokens consumed at the chosen model's rates. The replacement applies when using Claude Managed Agents. On Amazon Bedrock, AWS bills the sessions and this rate does not apply.